**Cache bugs that survive code review**

Some Claude API prompt-cache misses come from code that reads as correct. A serializer may emit different bytes for the same data, a dependency may shuffle the order of keys or fields, or a value may look fixed during a single call and still differ on the following one. Since the cache key comes from the exact bytes of the rendered prompt, any of these invalidates everything after it. Reading the source tends not to reveal them. Logging consecutive request bodies and running a payload diff on neighboring pairs does.